**Q: One of our developers says he can undo any of my Claude Desktop on 3P settings by editing his own Claude Code settings. Is he right?**

Not for the always-applied keys. Claude Desktop on 3P passes those straight to the Claude Code process as environment variables or launch options, and they take effect on every Code session. As a rule, neither a user's own Claude Code settings nor a separately deployed `managed-settings.json` can override them. Individual keys have exceptions, though. For example, a separately deployed managed-settings file that sets `skipWebFetchPreflight` takes precedence over the Desktop key of the same name, and a user who sets `FORCE_AUTOUPDATE_PLUGINS` keeps automatic plugin updates going despite `disableAutoUpdates`. Check each key you depend on for an exception like these.